Claude in Chrome has three troubleshooting steps for actions that don't work correctly on a webpage. The user should confirm that Chrome is on its latest version, disable any other extensions that might interfere with webpage interaction, and try a page refresh followed by starting the task over. One step concerns the browser, one the neighboring extensions, and one the task itself.